**Q: External storage in anthropic-sdk-go: do get, update and delete all return the same struct?**

Two of them do. On the Anthropic Go SDK's beta service `client.Beta.Organization.ExternalStorage`, `Get` and `Update` return `*anthropic.BetaExternalStorage`, while `Delete` returns `*anthropic.BetaDeletedExternalStorage`.

All three call /v1/organizations/external_storage/{external_storage_id}, and the verb tells them apart: `Get` uses GET, `Update` uses POST and `Delete` uses DELETE. Each takes a context, an `externalStorageID` string and its own params struct, including `Delete`.

```go
// query is an anthropic.BetaOrganizationExternalStorageGetParams
current, err := client.Beta.Organization.ExternalStorage.Get(ctx, externalStorageID, query)

// params is an anthropic.BetaOrganizationExternalStorageUpdateParams
updated, err := client.Beta.Organization.ExternalStorage.Update(ctx, externalStorageID, params)

// body is an anthropic.BetaOrganizationExternalStorageDeleteParams
deleted, err := client.Beta.Organization.ExternalStorage.Delete(ctx, externalStorageID, body)
```